`BetaClaudeTagSlackWorkspace` is the object returned by the Claude Tag Update Slack Workspace endpoint (`POST /v1/organizations/claude_tag/slack_workspaces/{id}`, beta, Claude API). It represents a Slack workspace that the organization has connected, either itself or through its Slack Enterprise Grid. The object carries the settings the workspace stores or, with `include_inherited`, the settings that apply in it.